Priya runs a reporting agent as a Managed Agents session on Amazon Bedrock. She wants to state what a finished report looks like, have the work graded, and let the agent revise a few times before it gives up.

Managed Agents calls this an outcome, defined by a `user.define_outcome` event. The beta List Events endpoint for Amazon Bedrock, `GET /anthropic/v1/sessions/{session_id}/events`, describes the stored event. Its `rubric`, either a file rubric or a text rubric, says how to grade the outcome. Its `max_iterations` is the number of evaluate-then-revise cycles before giving up, and it is null when the input event set none.

Priya can't use the feature on this platform. Amazon Bedrock does not support outcomes, so a request that sends `user.define_outcome` fails with a 400 error. When the error has details, `error.details.error_code` is `feature_unsupported_on_platform`.